**I figured each cloud has its own model ID and version header for Claude batches. What actually changes between the Claude API, AWS and Google Cloud?**

In the Create a Message Batch examples, neither of those changes. The Claude API, Claude Platform on AWS and Google Cloud (Anthropic managed) all name the model `claude-opus-5-5` and send `anthropic-version: 2026-10-21`.

The differences are the URL, the authentication and the workspace. The Claude API example calls `api.anthropic.com` with `Authorization: Bearer $ANTHROPIC_API_KEY` and names no workspace. The AWS example calls `aws-external-anthropic.$AWS_REGION.api.aws`, signs with AWS SigV4 and sets an `anthropic-workspace-id` header. The Google Cloud example calls `claude.googleapis.com` with a bearer token from `gcloud auth application-default print-access-token` and puts the project and workspace ID in the URL path.